Two requests may share one set of tool definitions while declaring different versions of the code execution tool, one `code_execution_20260120` and the other `code_execution_20260521`. No separate caller lists are needed for that, because the Claude API lets either tool version satisfy a tool that names either caller. The two strings are interchangeable inside `allowed_callers`, the property that permits sandbox code to call a tool. This line serves both requests:

```json
"allowed_callers": ["code_execution_20260521"]
```

Responses tag the caller as `code_execution_20260120` in both cases.